The `/explore-data` skill of Anthropic's Data Analyst plugin includes a PostgreSQL column details query for use when a data warehouse is connected. It reads from `information_schema.columns` and returns four fields per column: `column_name`, `data_type`, `is_nullable` and `column_default`. Results are sorted by `ordinal_position`. The value `'my_table'` is a placeholder to be replaced with the real table's name.

```sql
SELECT column_name, data_type, is_nullable, column_default
FROM information_schema.columns
WHERE table_name = 'my_table'
ORDER BY ordinal_position;
```